A public library consortium's support engineer wants a quick self-test to run whenever the Slack admin tool reports "not found" without further detail. In the Claude Tag API (beta, Claude Enterprise organizations only), one request does the job: list your workspaces with the same key and headers and no filter. Because that request names no resource, its status isolates the cause of a `404` that has no error code.

A `200` points at the failed request, where an ID in the path, body or query needs correcting. A second `404` means that the header `anthropic-beta: experimental-claude-tag-2026-10-21` is missing or that the API isn't enabled for the organization. Any other status is an error to fix first.

One check comes earlier. If the failed request sets up a channel, the engineer starts with the setup conditions in Slack, such as whether the channel is archived.